A backend engineer at a property management company starts an agent on a long document job and then finds herself checking the screen again and again to see whether it has finished. She has other work to do and would rather be told.

Claude Managed Agents supports this pattern with webhooks, which Anthropic made available to developers building with Managed Agents on May 19, 2026. The sequence has three steps. First, the developer defines an outcome, meaning a rubric describing what success looks like, which the agent works toward while a separate grader evaluates its output. Second, the developer lets the agent run. Third, a webhook delivers a notification when the agent is done. Because outcomes lets the agent self-correct without a human reviewing each attempt, she can leave the run alone until that notification arrives.